**Keeping a company-issued mail certificate with self-hosted Managed Agents**

Organizations that sign mail certificates with an in-house certificate authority don't have to abandon it to send risk detection email from a self-hosted Claude Managed Agents server. The server can be made to trust that authority. The other route is a mail certificate from an authority that the server already trusts. Until one of these is done and the server is restarted, the problem is identified in the log and in `check-mail` output by `the certificate is signed by an authority this host does not trust`.